**Q: Mintlify's results with Claude: what were the top-line numbers?**

Anthropic's case study of Mintlify, the developer documentation platform, reported four headline results with Claude:

- The AI documentation assistant resolved 67% of documentation queries without human intervention.
- Engineering code output per engineer increased 3-4x.
- Documentation bugs and outdated content fell by 40%.
- Time-to-market for new features was 50% faster.

The 67% and 40% figures concern documentation: how often questions got answered without a person stepping in, and how much broken or stale content was reduced. The 3-4x and 50% figures concern engineering output and the speed of shipping new features.